An HR business partner at a retail company tries to open a separate file for a hiring question, and Claude replies that the feature is off. He asks whether something broke. Nothing did. In the employment-legal plugin of Anthropic's claude-for-legal repository, the matter-workspace skill does not run when `Enabled` is `✗` under `## Matter workspaces` in the practice-level CLAUDE.md. The skill tells Claude not to raise an error, because the disabled state is the expected one for in-house users. Claude is instead to explain that workspaces are off and that the plugin works from practice-level context automatically for an in-house practice with one client. Users who actually work across multiple clients are told to re-run this command and select a private-practice setting:

```
/employment-legal:cold-start-interview --redo
```

For everyone else, the message ends: "Otherwise, you don't need `/matter-workspace` at all."